**Q: Will I get a 400 if I swap Claude models mid-conversation with thinking blocks in the history? What about going to an older model?**

As of 2026-09-03, no: a model switch does not fail a Claude API request. All of these return 200:

- an upgrade to a newer model,
- a downgrade to an older model,
- a round trip away and back,
- a downgrade combined with an edit to the conversation.

The result is the same whether `prefix_mismatch_behavior`, the setting that governs how edited history is handled, is `"error"` or `"drop_block"`. This was observed with `claude-opus-5`, `claude-opus-5-5`, `claude-fable-5` and `claude-fable-5-1`. A 200 does not prove that the earlier reasoning was used, since blocks the current model cannot read are dropped. The Preserved thinking page has the current rule.